The Enterprise Admin Console is where organizations that use it enter a Claude Platform on AWS connection for Claude Desktop on 3P, so no file is exported from the app. On claude.ai, switch to the organization that owns the deployment and open **Organization settings > Desktop 3P > Connection**. Choose **Claude Platform on AWS** under **Inference provider**, supply **Workspace region**, **Workspace ID** and the fields for your credential kind, and click **Save changes**. Devices need Claude Desktop 19.9903.0 or later. Check first whether the console also manages Claude Code outside Claude Desktop or Claude for Microsoft 365, because neither uses this connection.